One field and no beta header: that was all it took to pick up a newer code execution tool version through the Claude API SDKs after June 18, 2026. A Go or Ruby developer, like one using Python, TypeScript, Java, PHP or C#, selected the version through the tool's `type` value. The value that these seven SDKs added support for on that date was `code_execution_20260120`.